Some deployments have to control cost while still needing strong reasoning, others process high volumes, and others must respond in real time. Anthropic aimed one October 15, 2025 model release at all three. Offering near-frontier performance, and ranking then as both the fastest and the most intelligent model in the Haiku line, that release was Claude Haiku 4.5.